A solo developer has built a tool that lets people ask questions about uploaded files. A few large clients keep requesting features far beyond that, and he wants to know whether another company has grown from the same starting point by following such requests.

Chatbase did. According to Anthropic's case study, the product began as a document chat interface and evolved as enterprise customers pushed for more sophisticated features. It became a platform that helps companies automate support across multiple channels while maintaining their brand voice. It uses Claude and integrates with business systems so that its AI agents can take actions, from checking order status in Stripe to processing refunds with human oversight. In Chatbase's case, the force behind that change in scope was demand from enterprise customers.